**Shouting in the instructions file**

The `CLAUDE.md` file in Bogdan's fintech repository, which holds project instructions for Claude Code, has grown long and is studded with IMPORTANT and sentences in capitals. Lately Claude applies one capitalized rule about adding logging to places where it makes no sense.

Older Claude models sometimes needed such emphasis. Current Claude models follow a plainly worded line, and piling on emphasis mostly makes Claude over-apply the rule. Bogdan rewrites the logging rule as an ordinary sentence.

His other shouted lines need different treatment. A rule that can't bend should become a hook or a deny rule, which Claude Code itself applies instead of leaving the decision to the model. Where a line was capitalized only because it got lost in the long file, the fix is a shorter file.